The app name for Linked billing (beta, Claude Platform) appears to customers when they approve, so it should open with the product's own name, as "Example Analytics for Claude" does. It can't start with "Claude", "Anthropic", or a look-alike of either, and "official" can't sit next to either word. Customers also see the app's logo, or the app's initials when the developer hasn't uploaded a logo in the Claude Console.